Anthropic's Founder's Playbook argues for putting a prototype in front of potential users near the end of the Idea stage. In its words, "Real users reacting to something they can actually touch will tell you things that a dozen problem-solution discovery interviews couldn't." The guide separates the two activities by purpose. The earlier interviews establish that the problem being solved is real, while the prototype asks potential users to engage with the proposed solution.